**The handle that `app.registerTool` returns**

In the MCP Apps SDK (`@modelcontextprotocol/ext-apps` 1.7.0 or later), `app.registerTool` registers an app tool that Claude can call in an MCP App's view, and it returns a handle. The handle's `enable()`, `disable()`, `update()`, and `remove()` methods change the tool while the view is open. Calling `app.registerTool` again after `connect()` adds a new tool. Availability of app tools varies by organization and conversation. In TypeScript:

```ts
const addItem = app.registerTool(
  "add_item",
  {
    title: "Add item",
    description: "Add an item to the shopping list that is open in this view.",
    inputSchema: z.object({ name: z.string() })
  },
  async ({ name }) => {
    const item = document.createElement("li");
    item.textContent = name;
    document.querySelector("#items")?.append(item);
    return { content: [{ type: "text", text: "Added " + name + "." }] };
  }
);

await app.connect();

addItem.disable();
addItem.enable();
```